For each certificate registered against a tunnel, the Anthropic Terraform provider reports a SHA-256 value taken from the certificate's DER encoding. The hash is expressed as hexadecimal text in lowercase letters. It can be read from the items of the `anthropic_beta_tunnel_certificates` data source, where the attribute that holds it is named `fingerprint`.

```hcl
data "anthropic_beta_tunnel_certificates" "certs" {
  tunnel_id = "tnl_..."
}

output "first_sha256" {
  value = data.anthropic_beta_tunnel_certificates.certs.items[0].fingerprint
}
```